**The security-guidance plugin does not block changes**

The security-guidance plugin for Claude Code checks Claude's work on each file edit, at the end of each turn, and on each commit or push that Claude makes. None of these three layers block writes or commits. Findings reach the Claude instance that is writing the code as instructions, and Claude addresses them in the conversation. The review model can miss issues, so treat the plugin as one layer of defense in depth and not as a complete security solution.